A routing function full of keyword rules sits in front of a farm-management assistant. It guesses whether each message needs one agent or many, and the developer is tired of patching it.

Multiagent orchestration in Claude Managed Agents (beta, header `managed-agents-2026-04-01`) splits that responsibility. The developer chooses what is allowed: subagents (delegated tasks), dynamic workflows (a program that runs many agents in the background) and an advisor model. He can also restrict the agent to agents that he lists. The agent then determines when to use what it has been given.

His influence over timing goes through the system prompt, which should say when to use a workflow run, for example: "Use a workflow run when a request covers every field on the farm." The options live in the `multiagent` block under type `multiagent_20261001`, which Amazon Bedrock doesn't offer.